Two people at a logistics company are eyeing the same training. Wen is a backend engineer who has written a working Model Context Protocol (MCP) server and is preparing it for production. Dara has never seen how an MCP server and client relate, and has not written asynchronous code.

The Claude Academy course "Model Context Protocol: Advanced topics" is the right match for Wen. It is meant for engineers building production MCP servers who need to understand the protocol's advanced capabilities. It expects two things before a learner starts: a basic understanding of MCP servers and clients, and familiarity with async programming patterns. Wen meets both conditions and can begin. Dara meets neither yet, so she would first need to learn the basics of MCP servers and clients and become comfortable with async patterns.